The address `mcp.searchatlas.com` is where the SearchAtlas Toolkit plugin for Claude connects, and the component that makes that connection is a connector named Searchatlas. A separate piece of the plugin is triggered at the beginning of a session: a hook that the Claude marketplace listing names `SessionStart`.